The `get-started` skill in the XMemo memory plugin for Claude is meant to take a new XMemo user from install to a useful first result in under a minute, according to the plugin's Claude marketplace listing. It is used when the user has just installed or connected XMemo, is new to it, or asks what XMemo can do or how to start.